**I have a user ID and a `wrkspc_` ID. How do I connect the two in the Anthropic Python SDK so this person becomes a developer in that workspace?**

Call `members.add` on the Admin API's workspace endpoints. The workspace ID is the positional argument, while the user and the role are keyword arguments:

```python
import anthropic

client = anthropic.Anthropic()

member = client.organization.workspaces.members.add(
    "wrkspc_01JwQvzr7rXLA5AGx3HKfFUJ",
    user_id="user_01WxYzAbCdEfGhJkMnPqRsTu",
    workspace_role="workspace_developer",
)

print(f"user_id: {member.user_id}")
print(f"workspace_role: {member.workspace_role}")
```

The result has `user_id` and `workspace_role`, so you can confirm the assignment. Admin API credentials are required. If you use an `org:admin` access token in `ANTHROPIC_AUTH_TOKEN`, unset `ANTHROPIC_API_KEY` beforehand, since the SDK sends the API key when both are set.